Before changing any code in a screenwriting feedback tool on Claude Opus 5.5, its maintainer wants a starting measurement of how often long chats lose the model's reasoning. Her draft has one number: the average turn at which trouble begins.

For preserved thinking, where the Claude API rejects or drops `thinking` blocks that follow an edited turn, a migration baseline has three parts, measured on a slice of conversations:

- the share of conversations with a break
- the first-break turn, given as a median and a range
- the replayed-thinking coverage of the slice

The unit is the conversation, because a stale block fails again on every later request that replays it. Coverage also supports a clean verdict: "no changes recommended" applies when the slice replayed thinking on most turns and nothing was dropped.